Hobbyists using a pottery glaze advisor ask something, step away to mix a batch, and come back fifteen minutes later. By then the long recipe reference is no longer reused, so the developer looks for a "permanent" storage option.

Prompt caching on the Claude API has no such type. `ephemeral` is the only supported cache type, and an entry lives for 5 minutes unless the 1-hour duration is set. A basic request in Python uses the default lifetime:

```python
response = client.messages.create(
    model="claude-opus-5-6",
    max_tokens=1024,
    cache_control={"type": "ephemeral"},
    system=glaze_reference,
    messages=[{"role": "user", "content": "Why did my glaze crawl?"}],
)
```

Here `client` is `anthropic.Anthropic()` and `glaze_reference` is the app's text. Fifteen-minute gaps outlast the default lifetime but fit within the 1-hour duration, so that setting suits the advisor.